**`workflows.predefined_agents` and inline agents in Managed Agents**

`workflows.predefined_agents` lists already created agents that a workflow run may use in Claude Managed Agents (beta). A workflow is a program the agent writes to run many agents, and a run draws on these predefined agents, on inline agents that the workflow defines itself, or on both. With no agents listed, the workflow defines all of them. Inline agents use the model of the agent that the session runs, so this list is how a run gets another model. Amazon Bedrock doesn't support the `multiagent_20261001` type.

```json
{
  "multiagent": {
    "type": "multiagent_20261001",
    "workflows": {
      "type": "enabled",
      "predefined_agents": [{ "type": "agent", "id": "agent_01Lm4cV8yQ2tNs7XbKdR5h" }]
    }
  }
}
```